Sometimes one Claude Managed Agents session needs a different model, system prompt or tool list than its agent defines. The normal home for `model`, `system` and `tools` is the agent object, which is created first and reused across sessions. For a change limited to a single session, the developer passes a different form of the `agent` field to `client.beta.sessions.create` in the TypeScript SDK. That form is called `agent_with_overrides`.